**Billing on seat-based Claude Enterprise plans**

Seat-based Claude Enterprise plans, the legacy plans with Standard and Premium seats, charge a flat monthly fee per seat. That fee includes usage limits. This billing structure differs from the usage-based model that applies to new Enterprise contracts. For specific information about seat-based Enterprise pricing, an organization reaches out to its Anthropic Contact or to Anthropic's Sales team.